A developer building a lobby kiosk for a hotel authenticates his Windows app to Zoom with a JWT token. He put his startup logic in the login callback, and it never runs.

He chose the wrong method of `IAuthServiceEvent`, the Zoom Meeting SDK interface for authentication events. Two of its methods look alike:

```cpp
void onAuthenticationReturn(AuthResult ret) override;
void onLoginReturnWithReason(LOGINSTATUS ret, IAccountInfo* pAccountInfo, LoginFailReason reason) override;
```

`onAuthenticationReturn` delivers the authentication result, meaning JWT token validation. `onLoginReturnWithReason` delivers the login result with a fail reason, and it is for user login, not JWT. According to the Virtual Method Implementation Guide in the partner-built Zoom plugin, in Anthropic's knowledge-work-plugins repository, only `onAuthenticationReturn` fires with JWT auth, and the other methods are for user login. He moves his logic into `onAuthenticationReturn`. He still defines `onLoginReturnWithReason`, because the class will not compile without it.